**Who stores the tokens once a customer has approved?**

Your back end does. Of the three parties that link a customer, the customer's browser carries the click, the approval and the returned code, while `auth.claude.com` hosts sign-in and issues the results. The remaining work falls to your server: verify `state` and `iss` on the callback, trade the code at `auth.claude.com`, and save the connection ID and OAuth tokens that come back. That trade is called the code exchange, and it completes linking in Linked billing, a beta part of Claude Platform OAuth.